The owner of a small appliance-repair business wants customers to be able to type a question, show a broken dishwasher on camera, or ask to be called back later. She asks her contractor which ways of contact the integration can start.

Her contractor checks the Contact Center Integration guide in the Zoom plugin, a partner-built Claude plugin in anthropics/knowledge-work-plugins. The second step of its core architecture for Zoom Contact Center is starting a channel service, and it names four: chat, video, ZVA, and scheduled callback. Chat suits the typed question, video suits the dishwasher, and scheduled callback suits the later call. In the guide's order, the channel service starts after context and identity are initialized, and channel services are ended and cleaned up in the final step.